PCB Checker for KiCad is a Claude marketplace plugin that, besides checking a design, lets Claude export files from it. Its listing on claude.com names the possible outputs from a KiCad design as Gerber and drill files, a PDF of the schematic, a picture of the board, or a parts list.